**Can I keep my Claude federation setup in code instead of clicking through the Console?**

*We have several organizations and I'm tired of recreating the same federation config by hand. Is there an API for this?*

Yes. The Claude Admin API creates and manages Workload Identity Federation (WIF) resources programmatically. It covers three resource types: service accounts, federation issuers and federation rules. The endpoints share the `/v1/organizations` path prefix with the rest of the Admin API.

Your situation is one of the intended uses. With these endpoints you can hold federation configuration in infrastructure as code, provision it from CI, and reproduce the same setup across organizations, rather than repeating the steps in the Claude Console for each one.